**`op.tool` and flute count in Fusion**

`op.tool` is the route for setting flute count on a Fusion CAM operation, according to the CAD adapter reference in the Claude for Manufacturing plugin. Trying to set it through operation parameters fails silently. Going through `op.tool` has a side effect: it resets the feeds. The reference's order is therefore tool first, feeds last, with both read back afterwards.